Claude Haiku 5.5 applies its prompt-length pricing one request at a time. The model has a threshold of 100,000 prompt tokens, and a request over that threshold pays the higher prices. A cache hit, meaning part of the prompt is retrieved from the prompt cache, does not exempt the request. The higher prices are also not retroactive: requests sent earlier keep the prices at which they were billed.